Dmitri has an empty folder and a plan for an interactive recipe scaler that an AI host can show in a conversation. He has been adding npm packages one at a time, each time an import fails, and he wants the full list up front.

He is setting up an MCP App by hand: a TypeScript project that pairs a Model Context Protocol tool with a UI resource. With Node.js 20 or higher installed, two commands cover the dependencies:

```bash
npm install @modelcontextprotocol/ext-apps @modelcontextprotocol/server @modelcontextprotocol/node @modelcontextprotocol/express express cors
npm install -D typescript vite vite-plugin-singlefile @types/express @types/cors tsx
```

The first line installs the four `@modelcontextprotocol` packages along with `express` and `cors`. The second, using `-D`, adds the development tools: TypeScript, Vite, the single-file plugin, type definitions for Express and cors, and `tsx`, which runs the server. Vite with `vite-plugin-singlefile` is optional if Dmitri configures CSP (Content Security Policy) instead.